**Auditing firewall rules for unused Anthropic entries**

During a review of firewall rules, an entry such as `34.162.46.92/32` labeled as Anthropic marks an address that Anthropic has stopped using. Four others share that status: `34.162.102.82/32`, `34.162.136.91/32`, `34.162.142.92/32` and `34.162.183.95/32`. All five were outbound addresses, the kind Anthropic uses to connect to customer systems. Anthropic classes them as phased-out IP addresses, and they should be taken out of firewall rules and IP allowlists.